A QA analyst is asked to verify that a new invoice-summary ability shipped with the team's agent. Her current method is asking the agent whether it can summarize invoices and judging the reply, which tells her little about what was loaded.

The ability is a skill inside a plugin, and the Claude Agent SDK reports available skills in the init message, the system message with subtype `init`. She should verify that the skill appears in its `skills` list with the correct namespace, meaning the plugin name attached to the skill name. In TypeScript:

```typescript
import { query } from "@anthropic-ai/claude-agent-sdk";

for await (const message of query({
  prompt: "Hello",
  options: { plugins: [{ type: "local", path: "./billing-plugin" }] }
})) {
  if (message.type === "system" && message.subtype === "init") {
    console.log("Available skills:", message.skills);
  }
}
```

In Python, the same list comes from `message.data.get('skills')` on the init `SystemMessage`. She can then invoke the skill as `/plugin-name:skill-name`.